A food-truck scheduling agent in TypeScript has a `catch` around its one-shot parsing calls but none around its streaming view or its tool loop, and a rare crash comes from exactly those places. The agent uses structured outputs on a model later than Claude 5.5, where a schema mismatch can end with `schema_enforcement_failed`.

At that stop reason, a Claude SDK stream helper with an output format raises what `client.messages.parse()` raises when JSON is cut short: `AnthropicError` in TypeScript, `pydantic.ValidationError` in Python. The error doesn't name the stop reason. The tool runner, the helper that executes Claude's tool calls, can raise the same error when it has an output format. With some exceptions, it doesn't run the calls that remain in the response. All three paths need the `catch`, and the resend is left to the agent's code.